Picture two pipeline jobs that upload versions of one plugin to Claude Platform's Plugins API with a single key. Both versions show the same `api_key_id`, so a job whose upload failed cannot tell from the key which version is its own. The same gap appears when a job never learned its key's ID. The remedy is a piece of text that each build sets differently and later matches against what was stored. That text goes in the version's `release_notes` field.